Kwame's team is moving its identity service to a new host. Before the move, he wants to see exactly where his company's Anthropic organization looks for the service's signing keys, or whether the keys are stored directly in the registration.

He can find out from the nested fields of `jwks` on the `anthropic_federation_issuer` data source, part of the public-beta Anthropic Terraform provider. JWKS means JSON Web Key Set, and a JWK is a single key in that format.

Under `jwks.discovery`, the `discovery_base` String is set when the discovery URL differs from `issuer_url`, the value that a token's `iss` claim must match. Under `jwks.explicit_url`, the `url` String is the JWKS endpoint. Under `jwks.inline`, `keys` holds the inline JWK objects, and its type is String. All of these fields are read-only in the data source, so Kwame uses them to inspect the current setup.